**Why Desktop Extensions stopped loading in Claude Desktop v1.19367.0**

Desktop Extensions (`.dxt` and `.mcpb` files) that had loaded by default in earlier versions of Claude Desktop stopped doing so with the release of 2026-07-07, v1.19367.0, unless an administrator had explicitly turned them on. The cause was a flipped default in managed configuration: a setting that had been `true` when left unset became `false`. The key behind this behavior was `isDesktopExtensionEnabled`.